**Hunting for a change that may not exist**

Mei-Ling, who looks after an internal writing assistant, has spent an hour comparing two requests. She turned on cache troubleshooting, received a reason for a miss, and assumed that something in her prompt had shifted. The response held this:

```json
"diagnostics": {
  "cache_miss_reason": {"type": "previous_message_not_found"}
}
```

In the beta Messages API, `cache_miss_reason` explains why the prompt cache couldn't fully reuse the prefix of the request identified by `diagnostics.previous_message_id`. The type `"previous_message_not_found"` says something narrower: the API has no stored record of the request that this ID references. It does not mean that the current request changed.

Mei-Ling should therefore not count this result as evidence of an edited prompt. Real differences have their own variants, such as `BetaCacheMissSystemChanged` for `system` and `BetaCacheMissToolsChanged` for `tools`.